**Comparing fast and standard inference usage**

Separating tokens processed in `fast` mode from those processed in `standard` mode takes one grouping dimension. On the Claude API's beta endpoint `GET /v1/organizations/analytics/usage`, adding `group_by[]=speed` breaks the rows out by inference speed mode, and the mode for each row appears in `group.speed`. A report requested without that dimension shows null in the field. Requests need a key with the `read:analytics` scope or an Admin API key, and they fail with a 400 error for organizations with HIPAA readiness enabled.